Before recommending a job-hunting aid to graduating students, a career adviser at a coding bootcamp wants to know exactly what it lets Claude do. He is looking at the Dice listing in the Claude Marketplace, an integration for finding active tech jobs, and wonders how many separate capabilities it adds.

The answer is under the "Tools" heading on the listing page at claude.com/marketplace/plugins/dice. That list has a single entry:

```
search_jobs
```

Dice therefore provides one tool, and its name is `search_jobs`. This matches the purpose the listing describes, which is access to Dice's database of active tech jobs through conversational AI search within Claude. The adviser can tell his students that the Dice listing names this one job search tool and no others.